**Projects in the automatic copy: instructions and links**

A project brought by the automatic copy of earlier third-party sessions in Claude Desktop on 3P handles its instructions according to version. In 20.12914.0 or later, new tasks follow the copied project's instructions immediately, except when the project was already on this computer. Earlier versions wait for you to accept the instructions, and so does any project that an earlier version copied. The project's links aren't part of the copy, so add them again.